**How to pre-warm a system prompt on the Claude Messages API (Python)**

Pre-warming loads a shared prompt prefix into the prompt cache before any user arrives, which can lower time-to-first-token on the first interaction. Send the warm-up call when the application starts, or on a schedule, and send user requests after it completes.

1. Define the system prompt once, with `cache_control` on its text block.
2. Send it with `max_tokens=0` and a placeholder user message.
3. Reuse the same model and system prompt for real traffic, with a normal output budget.

```python
import anthropic

client = anthropic.Anthropic()

SYSTEM_PROMPT = [
    {
        "type": "text",
        "text": "You are an expert software engineer with deep knowledge of distributed systems...",
        "cache_control": {"type": "ephemeral"},
    }
]


def prewarm_cache() -> None:
    client.messages.create(
        model="claude-opus-5-6",
        max_tokens=0,
        system=SYSTEM_PROMPT,
        messages=[{"role": "user", "content": "warmup"}],
    )


def respond(user_message: str) -> anthropic.types.Message:
    return client.messages.create(
        model="claude-opus-5-6",
        max_tokens=1024,
        system=SYSTEM_PROMPT,
        messages=[{"role": "user", "content": user_message}],
    )


prewarm_cache()
response = respond("How do I implement a binary search tree?")
for block in response.content:
    if block.type == "text":
        print(block.text)
```

When `respond` runs, the system-prompt prefix is already cached.

A warmed entry expires like any other. Its TTL (time to live) is 5 minutes by default, so keeping it warm through idle periods means calling `prewarm_cache()` at least every 5 minutes. If the gaps between user requests run longer than that, switch to the 1-hour cache duration.

Some applications warm the cache with `max_tokens: 1`. A budget of 0 is the better choice wherever the request permits it: nothing is generated, so you have no one-token reply to throw away, you pay for no output tokens, and the purpose of the call is clear.